The night before leaving for a trade fair, Kofi Watanabe has an empty suitcase and four questions. Is the morning flight on schedule? Will it rain where he is going? What should he pack? How much has this trip cost so far?

He keeps his plans in Tineo, a travel-planning service with a plugin in the Claude marketplace, and he has connected it to Claude using his Tineo account, which the connection requires. With that link in place, Claude can check flight status, check trip weather, generate a packing list and review expenses. All four of his questions match something on that list, so he can ask them in one conversation. If the flight news makes him want a different departure, an edit through Claude would change only his Tineo itinerary and would leave the airline reservation untouched.